**Probe the last compaction summary**

Compaction in the Claude API, the `compact_20260112` context edit under the `compact-2026-01-12` beta, can fire more than once during a long agent run, producing one summary each time. When testing which details were preserved, use the last of these summaries, because it covers the most history. The Python Claude Cookbook notebook of March 20, 2026 selects it from `compaction_events`, its own list of logged compaction events, and skips the probe if that list is empty:

```python
last_ev = compaction_events[-1]
summary_text = last_ev["summary"]
```